**The feature-risk-assessment skill: what it produces**

The feature-risk-assessment skill is part of the product-legal plugin in Anthropic's claude-for-legal GitHub repository. It handles a single feature or product area that needs deeper scrutiny than a launch review gives. Its output is a standalone document of 2-4 pages. The skill describes that output as "a decision document someone reads and then decides," and it rules out two other forms: the assessment is neither a slide deck nor a memo to file.